Orders from a tea exporter's search ads fell sharply this month, and each remaining order costs more to win. Sunita, who oversees the campaigns on Google, Bing and Yahoo! JAPAN, knows that one report will not explain it and that the answer needs several rounds of digging.

The Windsor.ai for Search Ads plugin in the Claude marketplace includes an agent named `search-ads-analyst`, described as a search ads analyst for Windsor.ai. It is meant for multi-step work across Google Ads, Microsoft Ads (Bing Ads) and Yahoo! JAPAN Ads. Two of its stated examples match Sunita's trouble: diagnosing a drop in conversions, and diagnosing a rise in CPA, or cost per acquisition. Because her question spans three platforms and takes more than one step, `search-ads-analyst` is the part of the plugin suited to it.